Because her company's stack is Ruby, a developer at a gym franchise is writing the program that handles an agent's requests to freeze or cancel memberships. Her first draft executes every request the moment it arrives.

The draft skips a step. These actions are custom tools in Claude Managed Agents (beta), and her program is the worker of a self-hosted sandbox. A custom tool call has a permission outcome, which bears on whether the call is allowed. The prebuilt SDK worker, `EnvironmentWorker`, acts on each call's outcome, although only in certain SDK versions, and it exists only in the Python, TypeScript and Go SDKs.

A worker that you write yourself should do the same. Her Ruby program should check the permission outcome that goes with each `agent.custom_tool_use` call and act on it before it touches a membership.